**My plugin runs fine on my dev machine. I take it I should still try it somewhere fresh before publishing it for Claude Code users?**

Yes. Testing on a clean install is one of the distribution practices recommended by the plugin-structure skill's manifest reference, part of the plugin-dev plugin in anthropics/claude-plugins-official. The purpose is to verify that the plugin works without your development environment.

Two other checks from the same list belong before release. One is to complete the metadata before publishing, with all fields filled in. The other is to validate the manifest, the `.claude-plugin/plugin.json` file, by using validation tools.